**Q: Plugin is in my own `enabledPlugins`, but Claude Code doesn't download it at startup anymore. Bug?**

Probably not. Claude Code 2.1.349 (December 16, 2026) changed startup to stop downloading a plugin from your own `enabledPlugins` setting in two situations:

- Only the project declares the marketplace that the plugin comes from.
- The project sets custom environment variables.

Either condition is enough. If one of them describes the project you opened, listing the plugin in `enabledPlugins` won't get it downloaded at startup. Install it yourself by running the `claude plugin install` command. You can confirm that you are on 2.1.349 or later with `claude --version`.